A homemade `{ ok: true, message: "done" }` object comes back from every handler in a bakery wholesaler's TypeScript agent, which lets Claude key orders into a desktop program. The developer also isn't sure how many presses to send when no count arrives.

The computer toolset (`BetaAbstractComputerToolset20260801`, in beta in the TypeScript SDK) defines the shapes. `screenshot` resolves to `{ data, mediaType: "image/png" }`, where `data` is base64 image data. `cursor_position` resolves to `{ x, y }`, a `BetaComputerCursorPositionResult`. `left_click` can return nothing, because Claude reads "Clicked." For `key`, `input.repeat ?? 1` falls back to a single press.

```typescript
protected override async cursor_position(
  ctx: BetaToolsetCallContext,
  input: BetaComputerCursorPositionInput
): Promise<BetaComputerCursorPositionResult> {
  const { x, y } = await this.display.cursor();
  return { x, y };
}

protected override async key(
  ctx: BetaToolsetCallContext,
  input: BetaComputerKeyInput
): Promise<void> {
  await this.display.press(input.text, input.repeat ?? 1);
}
```

`display` stands for the developer's wrapper around the desktop. The SDK puts no limit on `repeat`.